**Copy that shows unrepresentative results**

Marketing copy sometimes shows results that are not representative, the situation associated with the phrase "results may vary". That raises two matters for a reviewer: whether a disclosure is needed, and what form it would take. Anthropic's claude-for-legal repository leaves both to research and directs Claude to look them up. The direction is written into marketing-claims-review, a skill of the product-legal plugin.